# Troubleshooting: Unexpected Values on a Bedrock Memory Store

These entries cover Managed Agents memory stores, the named containers for agent memories in the Claude API beta on Amazon Bedrock.

**`resource_arn` is null.** This is a valid state: the field is null for a store that was created without an ARN. When a value is present, it runs to at most 512 characters and never changes.

**`resource_arn` doesn't look like an IAM role.** It isn't meant to. The field holds the ARN of the memory store itself. A role ARN can appear elsewhere, in `created_by`, which identifies the caller that made the store and may be an object with `type` `"role_actor"`, an `arn` and a `role_id`.

**Reading `created_by.arn` fails.** Check for null first. The whole `created_by` field is null when no creator was recorded.

**A null check on `description` never fires.** An unset description comes back as an empty string, so compare against `""`.

**`updated_at` moved although nobody edited the store.** Look at `archived_at`. Archiving a store also sets `updated_at`, which otherwise records the last change. This happens the first time only, so archiving again leaves `updated_at` alone. If `archived_at` is null, the store hasn't been archived.

**No memory directory is mounted in the sandbox, and no bucket was requested.** Both are expected with the `{"type": "managed"}` backend, the only backend type listed. The service manages the memories, you supply no S3 bucket, and nothing gets mounted in the sandbox.